Saving the apt signing key on Linux, a step in installing Claude Code packages or the desktop app, needs a destination that curl can write to. Two things are worth checking when the write fails. First, the download command must include its `sudo`, so copy it afresh in full. Second, the folder in the key path must exist; when it is missing, create it with the command below, replacing the placeholder with the real folder path.

```bash
sudo install -d -m 0755 /path/to/key-folder
```

The error that signals this failure is `curl: (23)`, for example `curl: (23) client returned ERROR on write`.